**After deleting a resource with the Anthropic Ruby SDK, I log the `id` from the response. A colleague says that field is on its way out. What should I read?**

Read the resource-named ID field, meaning the field named after the thing you deleted. The Anthropic Ruby SDK deprecated `id` on delete responses across three releases in December 2026:

- 2.21.0 (2026-12-14) added `skill_id`, `message_batch_id` and similar fields, and added `telemetry_destination_id` to the telemetry destination delete response.
- 2.23.0 (2026-12-18) added resource-named ID fields to Claude Tag delete responses.
- 2.24.0 (2026-12-21) added them to more delete responses.

Each release deprecated `id` on the responses it touched. After deleting a skill, for example, log `skill_id`.